"Where is the switch for Japanese?" asks a developer who is adding a rules explainer to a board game companion app. He has searched the request options of the Claude Messages API for a locale setting and found nothing to turn on.

Nothing has to be enabled: multilingual support is always on in the Messages API. What he does control is the reply language. Claude models, Claude Opus 5.6 included, infer it from the conversation, but a production app should state it explicitly. The system prompt is the most reliable place, because the instruction then stays stable across every turn. With the Python SDK:

```python
import anthropic

client = anthropic.Anthropic()

message = client.messages.create(
    model="claude-opus-5-6",
    max_tokens=1024,
    system="Always respond in Japanese, regardless of the language the user writes in.",
    messages=[{"role": "user", "content": "Can I trade cards on another player's turn?"}],
)

print(message.content)
```